**Answering "what moved the number?"**

A round of edits to a Claude-powered app ends, the eval reruns, and the score differs from before. To treat the difference as meaningful, someone has to point at the behavior responsible: perhaps the tuned component engaged more or less often, or particular cases flipped in the run's traces. Without such a pointer, the movement could equally be noise or an artifact of measurement. Eval hill-climbing applies this test to each round and calls it tying the delta to a mechanism.